An online school already runs its tutoring app through one workspace that writes to the company bucket. Now a developer adds a second workspace for a lesson-planning tool, selects the same bucket, and sees fresh objects immediately. She can't treat them as confirmation.

On Claude Models on Google Cloud (Anthropic managed), the usual check for the beta Enterprise Frontier Safeguards (EFS) is to send test requests and watch for new objects under `safeguards-data/slab/` in the organization's folder. When another workspace already sends data to that bucket, new objects don't show that the bucket selection took effect for the new workspace.

The step that fits is to ask the Anthropic account team before sending real traffic. Until then, the lesson-planning tool's real requests stay off the new workspace.